The policy at Amir's organization says data must stay within its own cloud environment. As the architect choosing an AI model for the legal department, he assumed that rule excluded Claude.

It doesn't have to. Claude is also available through AWS Bedrock and Google Cloud Vertex AI, which Anthropic describes as in-tenancy options for organizations with this kind of policy. Running Claude through either platform changes two things: where the data resides and whom the organization contracts with.

Amir should be careful about one point when he presents the design. An in-tenancy deployment on AWS Bedrock or Google Cloud Vertex AI does not by itself switch off safety monitoring, in which automated systems process retained data for potential harm and flagged content can reach a limited group of human reviewers. His proposal should present the choice as one about data location and contracting party.